To stream Zoom meeting audio to AssemblyAI for transcription, the Zoom plugin's Linux bot guide in anthropics/knowledge-work-plugins opens a WebSocket connection in Step 6. The address is `wss://api.assemblyai.com/v2/realtime/ws?sample_rate=32000`, where the query parameter sets a sample rate of 32000. Authentication is an `Authorization` header carrying the API key.

```cpp
ws.connect("wss://api.assemblyai.com/v2/realtime/ws?sample_rate=32000", {
    {"Authorization": api_key}
});
```

The call appears in the `connect()` method of the guide's example class, which is named `AssemblyAIClient`.